**Q: If I set `reuse: false` in my Claude Approvals policy, or leave `reuse` out, every push wipes all approvals. Right?**

No. `reuse` is the key in `.claude/approvals.yml` that says which earlier approvals and classifier answers continue to count after a push that changes the diff. Even when the file omits it or sets it to `false`, some results can still count after a push, including these:

- **The push changes only files that no rule matches.** Earlier approvals and answers can still count.
- **The diff returns to an earlier version.** An approval, a Code Review pass, or a `repo/` or `org/` classifier's answer can count if the diff is back at the version it was given on.